Installed tools alone do not make an organization ready to create agents with Terraform. A machine can have Terraform 1.11 or later and the `ant` CLI, and the organization still needs access to Claude Managed Agents before a configuration can create an agent or its environment. In the beta Anthropic Terraform provider, that access requirement applies to the Managed Agents resources, for example `anthropic_beta_agent` and `anthropic_beta_environment`.